**How precise is the location Claude uses? I've seen both "city" and "country" mentioned and assumed one was a mistake.**

Both are correct, since they describe two different uses in Claude's consumer products such as Free, Pro and Max. For optional product features like web search, Claude may determine location at the city/region level from your IP address, and you can disable that. For mandatory platform security and anti-abuse, Anthropic infers location at the country/region level from your IP address plus other signals, and that can't be toggled off. Anthropic describes both as coarse-grained, with the feature-related use working at the finer level of the two.